After a model upgrade to Claude Opus 5.6, a sports league's fixture generator began failing with HTTP 400. Only the model name had changed. The PHP request still set aside a set number of tokens for reasoning.

That setting is the fixed thinking budget, `thinking: ['type' => 'enabled', 'budgetTokens' => N]`. It has been removed on Claude Fable and Mythos 5, 5.1 and 5.2, on Opus 4.7+ and on Sonnet 5+, and sending it to any of them returns a 400. On Opus 4.6 and Sonnet 4.6 it is deprecated. For every one of these models the replacement is adaptive thinking, where Claude decides when and how much to think. In the Anthropic PHP SDK:

```php
$message = $client->messages->create(
    model: 'claude-opus-5-6',
    maxTokens: 16000,
    thinking: ['type' => 'adaptive'],
    messages: [['role' => 'user', 'content' => $leagueConstraints]],
);
```